Marisol manages a team of twelve at a logistics firm. Some of her staff have never used an AI assistant, two of them write software, and she wants one place to send everybody for structured lessons instead of forwarding scattered blog posts.

Claude Academy fits this need. Its catalog at academy.claude.com/courses holds courses on working with AI, building with Claude, and the Model Context Protocol (MCP). The catalog is arranged in five groups: "Start your journey", "Learn the products", "Become AI fluent", "AI Fluency, for your world" and "Build with the API". Marisol can point newcomers to "Start your journey", where Claude 101 is listed, and send her two developers to "Build with the API", where Building with the Claude API appears.